**Q: I want a civil rights movement lesson from the `k12-lesson-plan-creation` skill. What should I have ready so it doesn't need to ask me a bunch of things first?**

Anthropic's `k12-lesson-plan-creation` skill tells Claude to ask for missing inputs before generating a social studies lesson. There are five. Give a grade band (K–2, 3–5, 6–8 or 9–12) and a topic or era, which in your case is the civil rights movement. A compelling question, meaning a contestable question that could anchor a multi-day unit, is optional, and Claude is told to draft one if you have none. A specific standard or focus skill, such as causation or sourcing, is also optional. Your state is required, because social studies standards are state-specific. If you don't name it and it can't be inferred, Claude is told to ask.